`/clear` is the Claude Code command that resets the context window. It removes the accumulated history of a session while preserving the CLAUDE.md configuration, the project context file Claude loads into every conversation. Anthropic's CLAUDE.md guide (November 25, 2025) recommends running it between distinct tasks and compares it to closing one work session and opening another. Its example is finishing authentication debugging and moving on to a new API endpoint.

```
/clear
```